**Steps to replace a customer's long-lived credentials**

A real estate listing writer has a brokerage whose stored renewal credential is eleven months old. The developer needs to replace it and wants the order of operations right.

That credential is a refresh token in Claude Platform OAuth Linked billing (beta). A connection has one when the customer approved `offline_access`, and it has a 1-year expiry. Relinking pauses billing through the connection, so agree on a time with one of the brokerage's Admin or Billing members. Then:

1. Look at the brokerage's user profile, and unlink it if the status is **Linked**.
2. Send the brokerage to approve again. Reuse the existing profile and request the same scope, with `offline_access` in it.
3. Overwrite the earlier `connection_id` and OAuth tokens with the new ones.

The profile reads **Linked** again at the end.